**Q: Is there a cheap wording change that gets a richer result out of Claude without restructuring the prompt?**

Try adding modifiers, which are words that ask for more quality and detail. They can improve the output of current Claude models, and framing instructions with them is a recommended step when migrating from earlier generations. Here is a bare request:

```text
Create an analytics dashboard
```

And the stronger version:

```text
Create an analytics dashboard. Include as many relevant features and interactions as possible. Go beyond the basics to create a fully-featured implementation.
```

The task is identical in both. The two extra sentences tell Claude how ambitious the implementation should be.